**A posture check fails on a missing header**

A developer at a logistics company is building an internal security dashboard on Claude Platform's Compliance API. Her shared HTTP helper sends no version header, and she notices the gap when her new call to the Security posture endpoint fails with HTTP 400, type `invalid_request_error`:

```text
anthropic-version: header is required
```

The request left out `anthropic-version`, the header that names the API version. Only some Compliance API endpoints answer an omitted header with this message, and the Security posture endpoint is one of them. Not seeing the message from another endpoint is therefore no reason to leave the header off.

The fix is to set `anthropic-version` to one of the available API versions on every request. Putting it in the shared helper covers all of the dashboard's calls at once.